A company with no direct agreement with its Claude Platform vendor falls outside the route for asking Anthropic for zero data retention (ZDR), and so does one that Anthropic can't verify as established from public records, or one that doesn't use the vendor's product for its own internal business use. Missing any one condition is enough. For that reason, vendors keep referrals and enrollment links for customers who need ZDR and will probably qualify for the end-customer application.